**Reloading an MCP App view**

An MCP App view, the rendered instance of the app's UI inside Claude, starts from the app's HTML each time it loads again. State that existed only in the earlier instance doesn't carry over, including changes that Claude made through app tools (tools the view registers so that Claude can alter what's on screen). Anything the app needs to keep should be stored on the MCP server.